A finance lecturer preparing a workshop wants a document set sized to her class, perhaps smaller than the default or perhaps covering the whole deal. Anthropic's knowledge-wiki quickstart, which builds a wiki from the public SEC filings of a completed take-private deal, offers four tiers besides the default `core`. The `quickstart` tier holds 8 short filings around the deal. The `mini` tier has 26 filings yet less text than `core`. The `standard` tier has 37 filings. The `full` tier contains all 42 filings from the deal window, and it leaves out the FY2022 annual report that `core` includes. She selects a tier when fetching:

```bash
python3 fetch_data_room.py --tier=quickstart
```

If her students need that FY2022 annual report, `full` will not supply it.